**Q: Did Replit only recently move its agent over to Claude, around the time of Agent 4?**

No, the decision goes back further. Replit chose Claude as the underlying model for its AI agent in 2024 and has stayed with it across multiple generations of Anthropic models, according to Anthropic's Replit case study. Michele Catasta, Replit's President and Head of AI, tied the choice to a specific release: "We made the choice back when Sonnet 3.5 came out, and since then Anthropic has had the best coding models on the market." The ranking in that quote is Catasta's own claim. Replit's Agent 4 continues the arrangement, running on Claude Sonnet 4.6 and Claude Opus 4.7.